**Manual Entra install of Claude's Microsoft 365 connector: what exactly do I POST, and with which app IDs?**

Send two requests from Microsoft Graph Explorer, one for each service principal (the service-level identity of an app registration in your tenant). Both are required, and only the `appId` differs.

M365 MCP Client for Claude:

```
POST https://graph.microsoft.com/v1.0/servicePrincipals
{"appId":"08ad6f98-a4f8-4635-bb8d-f1a3044760f0"}
```

M365 MCP Server for Claude:

```
POST https://graph.microsoft.com/v1.0/servicePrincipals
{"appId":"07c030f6-5743-41b7-ba00-0a6e85f37c17"}
```

Adding the principals is the first step of manual setup in Microsoft Entra ID. Admin consent for the two apps still has to be granted afterward, and on Team and Enterprise plans a Claude organization Owner needs to enable the connector in Organization settings > Connectors before members connect.